**`/eval-builder` in Claude Code**

`/eval-builder` is a command added in version 2.1.347 of Claude Code, Anthropic's agentic coding tool. It tests another command, `/code-review`, on your past pull requests, so that you can see whether a change to your `REVIEW.md` file helps. The command arrived as a beta on paid Claude plans.

```
/eval-builder
```